**Q: I've been reading the LSEG plugin's bond relative value command. My understanding is that when I name a benchmark, it goes through pricing just like my own bond. Is that correct, and which figures get pulled?**

That is correct. In the pricing step, which is step 2 of `/analyze-bond-rv` in the LSEG Financial Analytics Plugin, Claude is told to call `bond_price` with the bond identifier(s), and to price the benchmark bond too if one was provided. From the pricing results, the command has Claude extract the clean/dirty price, yield, duration, convexity, DV01 and currency. The currency matters in the following step, because the risk-free yield curve is fetched for the bond's currency.